The ELA worksheets of the `k12-lesson-differentiation` skill pull tasks one at a time from shared content, each with a block like this, followed by a workspace block:

```json
{"type": "from_shared", "key": "tN", "label": "N"}
```

Task text is therefore identical on all three tiers and never re-typed. Writing space after each task is automatic, so no answer boxes are added. Vocabulary comes from `from_shared: vocabulary`, and the renderer formats the term–meaning pairs itself; a pipe-character table must never be typed into a `text` field. Tier-only add-ons, such as the Above tier's "Go further" extension, get their own headed sections.